Staring at an empty file, an open-source maintainer named Yusuf wonders which headings to use for the project notes that Claude Code will rely on. His library is tiny, and he worries that he must fill in a long template.

The claude-md-improver skill from Anthropic's CLAUDE.md Management plugin lists eight recommended sections for CLAUDE.md, the project-context file for Claude Code:

1. Commands
2. Architecture
3. Key Files
4. Code Style
5. Environment
6. Testing
7. Gotchas
8. Workflow

The list comes with a condition: "use only what's relevant". Yusuf does not need all eight. If his library requires no environment variables or setup, he can leave out Environment and keep the headings that hold real content. This fits the skill's principle that a great CLAUDE.md is concise and human-readable.